**Mods that Claude writes: how permission modes affect them in Claude Code**

Mods that Claude writes in a Claude Code session changed their start-up behavior in version 2.1.321 (November 9, 2026). In auto mode and bypass mode, they began turning on without asking the user. This held even when managed settings included `allowUnsandboxedCommands: false` or `allowManagedDomainsOnly`. In `dontAsk` mode, the same release made these mods not load.